**`inference_hooks_enabled` is true for us, but I don't see any hooks configuration in the settings response. Are prompts being inspected?**

No. Inference hooks ask your organization's endpoint for verdicts on prompts, and the Compliance API's `GET /v1/compliance/organizations/{organization_id}/settings` includes `inference_hooks_configuration` only when two conditions hold: `inference_hooks_enabled` is true, and an endpoint has been saved. Whenever the setting is absent, no prompt is inspected.

Once it does appear, expect some gaps. Roles excluded from inspection aren't reflected in it. It also never contains the endpoint address, the request headers, the signing secret or the blocked prompt message, so this call can't be used to retrieve those values.